**Senders of `user.custom_tool_result`**

`user.custom_tool_result` delivers a custom tool's result in Claude Managed Agents (beta), and your application isn't the only possible sender. With async tools, the agent calls tools from scripts, and a script can send that result itself. To do so in any environment, the script needs a call that can use a credential the API accepts for `user.custom_tool_result`. A self-hosted sandbox adds another path, since any code that can use the worker's credential can send it too. For these reasons, don't treat a custom tool's result as proof that someone approved a step.